A developer is building an onboarding agent on Claude Managed Agents that drafts welcome pages in Notion through Notion's hosted MCP server, which exposes Notion as agent tools. She has finished the OAuth sign-in and holds an access token and a refresh token. Now they need a home.

They go into a vault, Anthropic's credential store, as an `mcp_oauth` credential added with the SDK's beta method `client.beta.vaults.credentials.create(...)`:

```json
{
  "display_name": "Notion (workspace-foo)",
  "auth": {
    "type": "mcp_oauth",
    "mcp_server_url": "https://mcp.notion.com/mcp",
    "access_token": "<current access token>",
    "expires_at": "2026-04-02T14:00:00Z",
    "refresh": {
      "refresh_token": "<refresh token>",
      "client_id": "<your OAuth client_id>",
      "token_endpoint": "https://api.notion.com/v1/oauth/token",
      "token_endpoint_auth": { "type": "none" }
    }
  }
}
```

`display_name` sits at the top level, and everything else lives under `auth`. The credential is keyed by `mcp_server_url`. The nested `refresh` block enables automatic renewal. She then lists the vault in `vault_ids` when creating the session.